**Q: My job gave me a Claude login on their Enterprise plan. My chats are only visible to me, right? I figured my employer just pays the bill.**

Don't assume that. On a Claude for Work account, whether Team or Enterprise plan, the customer organization may access and export data submitted by its Users, and conversation history is one example of such data. Your employer is that customer. Under Anthropic's Commercial Terms of Service it is the Controller of the data you submit, while Anthropic acts as a Processor on its behalf. To learn what Claude usage policies your employer has set, ask your organization's administrators.